`status: "rejected"` from OpenShell's `GET /v1/proposals/{chunk_id}/wait` sends the agent to two fields: `rejection_reason`, what the reviewer typed, and `validation_result`, the prover's verdict. NVIDIA's Policy Advisor guide (v0.1.2) says that if either has content, the agent addresses that feedback in a revised proposal. If both are empty, it drafts something materially different or asks the user. On `status: "pending"` with `timed_out: true` it calls `/wait` again. Any non-2xx response is surfaced to the user, and the denied action is not retried without approval.